**I keep my git worktrees in my own directory, and Claude Code prompts me in the terminal when it goes to enter one. Can I stop approving this over and over?**

Yes, the prompt itself now has the way out. Claude Code 2.1.361 (January 6, 2027) added a "don't ask again" option to the terminal prompt for entering a git worktree outside `.claude/worktrees/`. A git worktree is an additional checkout of the same repository in another folder, and yours live outside `.claude/worktrees/`, which is the case this prompt covers. Next time it appears, choose "don't ask again" instead of a one-time approval. The option was added to the terminal prompt, and `claude --version` shows whether your installed version includes it.